A travel-rebooking agent was tested on typical requests, such as moving one flight by a day, and a cheaper Claude model handled them as well as a pricier one. In production, tangled multi-city itineraries fail, get rerun, and sometimes end up with a human agent.

The test looked at the wrong part of the workload. Claude models should be compared on the hardest tenth of a workload's tasks, because the tasks that the cheaper model fails decide the bill. A failed task is charged its tokens, the retry is charged again, and any downstream cost of the failure comes on top, here the staff time.

The team should pull the hardest tenth of real rebooking requests, run each candidate on that set, and compute cost per completed task with failures and retries included. The median request tells them little about these costs.